An administrator who wants OpenTelemetry traces from Claude Platform can add a telemetry destination and pick which workspaces go with it. Either the Console or the Admin API can be used to add the destination, so both a Console workflow and a scripted one are possible. This destination-based setup is how API tracing works, whereas SDK tracing starts from a language-specific install and a tracer provider.